A podcast transcription agent sometimes finishes a job moments after the application has reported it as running. The developer's workaround is to append the transcript as an extra `user` message directly behind the one with the running notice, hoping that separate messages keep the two results apart.

With async tools on the Claude Messages API, that doesn't work. A call becomes async when its first `tool_result` has `status: "running"`, and a later block for the same call delivers more output. Two results for one call need a response from Claude between them. The API merges consecutive `user` messages, so a second `user` message separates nothing.

When the transcript becomes ready while a request is in flight, store it. Let the response to that request return, then send the transcript in the message that follows that response.